Marta runs a small backend team whose API-design agent occasionally asks a stronger model for a second opinion. She has been hunting through the main conversation's token numbers for the price of those second opinions and cannot isolate it.

In Claude Managed Agents (beta header `managed-agents-2026-04-01`), that stronger model is an advisor, a `{"type": "advisor", "model": ...}` entry in the agent's `multiagent` roster. Every consultation runs as a real session thread, so its cost sits on that advisor thread and is not folded into the primary thread's numbers. Marta takes the thread id from the consultation's `session.thread_created` event and reads that thread's `usage`. In the Python SDK (`anthropic>=0.121.0`), where `ev` is such an event with `agent_name` equal to `anthropic.advisor`:

```python
BETAS = ["managed-agents-2026-04-01"]
thread = client.beta.sessions.threads.retrieve(
    ev.session_thread_id, session_id=session.id, betas=BETAS
)
print(thread.usage)
```